Priya, a lab technician who codes on the side, built a small MCP server that lets Claude look up which microscopes are free. It works when she asks Claude Code on her laptop, but her colleague Tom, two benches over, has no way to use it from his own machine.

The reason is where the server runs. An MCP server can run locally or at a public URL. In Priya's local setup, Claude Code starts the server on her own computer, so she is the only person who can use it. At a public URL, both Claude Code and the Claude app can connect to the server from other computers. To get there, Priya needs to run the server over HTTP, add sign-in, and host it at a public HTTPS URL.